**My understanding is that an Anthropic telemetry destination has only two content modes for its exported spans. Is that right?**

That's right. The Anthropic Terraform provider's `anthropic_beta_telemetry_destinations` data source exposes the setting as `items.traces.content_mode`, a read-only String that describes what the exported spans contain. Its available values are "metadata_only" and "content".

In the related attribute `items.traces.max_content_bytes`, content is defined as model prompts and responses, and tool inputs and outputs. That size limit applies once `content_mode` is `content`, so read the two attributes together when you review a destination's trace settings.